During a pilot, Kwame limited Claude's automatic pull request fixes to five named engineers. Now he wants Renovate's updates covered too, and he has already added the bot to the repository's configuration file and switched the repository on.

One organization setting remains. PR Steward, the Claude feature that addresses review feedback and attempts to fix failing checks, has a **Runs for** setting that controls which authors it works for. Kwame finds it on the **Claude Ship** page in **Organization settings**, under the **Steward** switch. If it's **Listed users only**, as in his pilot, he adds the bot's login to the listed users.

The spelling differs between the two places. Here he enters the full login, `renovate[bot]`, while `bot_authors` in `.claude/skills/steward/SKILL.md` uses `"bot:renovate"`. The step requires the Owner role or the Claude Ship Admin permission.